How a company's leadership treats AI determines part of its readiness score. A CEO who champions AI with a multi-year commitment earns 5-6, the "Transformation ready" level. A CEO who is interested but faces competing priorities corresponds to 3-4, or "Growing capability." Where AI is seen as an IT project, the score is 1-2, "Building foundation." These levels define the executive commitment dimension of the readiness matrix in Anthropic's Enterprise AI Transformation Guide.